Yuki builds internal tools for a game studio that runs on Google Cloud. She needs to give the studio's bug-sorting agent a new system prompt, and she has a project name, a workspace ID and an agent ID but no idea what address to send them to.

On Google Cloud (Anthropic managed), the Managed Agents Update Agent request is a POST to this URL:

```
https://claude.googleapis.com/v1/projects/$ANTHROPIC_GOOGLE_CLOUD_PROJECT/locations/global/workspaces/$ANTHROPIC_GOOGLE_CLOUD_WORKSPACE_ID/invoke/v1/agents/$AGENT_ID
```

The host is `claude.googleapis.com`. Her three values fill the three variables: `ANTHROPIC_GOOGLE_CLOUD_PROJECT` for the project, `ANTHROPIC_GOOGLE_CLOUD_WORKSPACE_ID` for the workspace and `AGENT_ID` for the agent being updated. Yuki puts the new prompt in the `system` field of the JSON body and sends the call with the beta header `anthropic-beta: managed-agents-2026-04-01`.